To avoid duplicates, Oksana, a DevOps engineer, plans to symlink her AWS config and credentials from her dotfiles repository into a general-purpose folder on a remote host. Her config calls a small script through `credential_process`, and the script sits in her home folder. She wants Claude Desktop on 3P Code sessions over SSH to read this setup.

The plan needs three changes. Those sessions read the AWS files from the folder on the host that matches `inferenceBedrockAwsDir` ("AWS config directory"), under the user's home folder. For that folder:

1. Use regular files, not links, so Oksana copies the files instead of symlinking them.
2. Give them a folder of their own instead of mixing them with other content.
3. Keep the `credential_process` program where the user cannot write, which means moving the script to a location that Oksana's own account cannot modify.